**Worked example: reworking a launch campaign with the Jitter connector**

Suppose a brand designer has connected Claude to the Jitter motion design platform through the Jitter connector from the Claude marketplace, and keeps a file named Launch Campaign.

*Step one: iterate.* She types a prompt that the connector's listing suggests: "Find my Launch Campaign file, make the animations more dynamic". The request draws on Claude's ability to browse, inspect and edit existing files and animations. The connector's tools for navigating and organizing content include `list_workspaces`, `list_folders` and `list_files`, along with `create_folder`, `rename_folder` and `delete_folder`.

*Step two: preview.* Claude can capture screenshots of artboards or layers, the parts of a Jitter design, so she asks for one to check the change. The tool list includes `screenshotNode`, next to `applyConf`, `searchConf`, `searchConfBatch` and `getEditorApiReference`.

*Step three: repurpose.* Another suggested use is adapting one animation into square, vertical and widescreen formats, and she asks for all three.

*Step four: multiply.* For content at scale, she requests campaign variations with different headlines and calls to action; the listing's sample prompt asks for 5.

*Step five: start fresh.* Claude can also create new Jitter files and animations from ideas and briefs, and `create_file` is among its tools. The two remaining suggested uses fit here: turning a product launch brief into animated social posts, and building an animated feature announcement from brand guidelines.